**The default workspace is mandatory for new apps**

A default workspace must be set on every new Linked billing app (Claude Platform, beta). It is the workspace in which requests with customers' own access tokens run, yet the requirement holds even for an app that never uses such tokens. Linking ends with your back end exchanging a one-time code for a connection to the customer's organization, and an app with no default workspace sees that exchange fail with `unauthorized_client`.